Devon writes training material for a chain of accounting offices. IT has not yet decided whether Claude in Excel and Word will run through AWS, Google Cloud or Azure, and Devon has put off taking screenshots in case each choice looks different.

He can start now. Claude's Office add-ins (Claude for M365) offer four third-party connection paths, meaning four ways to reach a model provider: LLM gateway, Bedrock direct, Vertex AI direct and Foundry direct. The gateway path routes requests through the organization's own gateway, while the three direct paths call Amazon Bedrock, Google Cloud Vertex AI or Microsoft Foundry. The IT admin selects one of the four during deployment. End users see the same interface regardless of which path was selected, so one set of screenshots covers every outcome.